# How to Install the Investment Banking Plugin and Run Three Commands

These steps set up the Investment Banking Plugin from Anthropic's anthropics/financial-services repository and produce three drafts.

**Step 1: Install.** Point Claude at the plugin's directory:

```bash
claude --plugin-dir /path/to/investment-banking
```

Alternatively, copy the plugin into your project's `.claude-plugin/` directory.

**Step 2: Profile the company on one slide.** A strip profile is a one-page company profile for a pitch book. Request one with:

```
/one-pager Target
```

The result is a single slide built on a PPT template and split into four quadrants: Overview, Business, Financials and Ownership. It keeps to the template's margins and branding.

**Step 3: Draft the CIM.** CIM stands for Confidential Information Memorandum.

```
/cim Target
```

This produces a full document rather than a single page. It contains an executive summary, a business overview, financial analysis and market positioning.

**Step 4: Model a combination.** The merger command takes a deal, so name both parties:

```
/merger-model Acquirer acquiring Target
```

It returns an accretion/dilution M&A analysis, sources and uses, pro forma financials, and sensitivity on purchase price and synergies.

**Step 5: Review.** The repository says that nothing in it constitutes investment, legal, tax or accounting advice, and it makes you responsible for verifying outputs. Have a qualified professional check the slide, the memorandum and the model.